The **Skill and plugin security scanning** switch turns scanning of added skills and plugins on or off for a Claude Enterprise organization. It's under **Policy** in **Organization settings** (https://claude.ai/admin-settings/skills?tab=policy). Where **Policy** is its own page, the switch is named **Plugin security scanning**. Changing it takes an Owner, a Primary Owner, or a custom role with **Libraries** set to **Can manage**. Switching it off lets members use items that the scan blocked.